`client.messages().create(params)` sends a message to Claude in the Anthropic Java SDK (2.x), and it goes to Amazon Bedrock when the client was built with `BedrockBackend.fromEnv()` as its backend. The `MessageCreateParams` object holds the Bedrock model ID, the token limit and the user message. This program calls Claude Opus 4.6 with a limit of 1024 tokens and prints the text blocks of the reply.

```java
import com.anthropic.client.AnthropicClient;
import com.anthropic.client.okhttp.AnthropicOkHttpClient;
import com.anthropic.bedrock.backends.BedrockBackend;
import com.anthropic.models.messages.MessageCreateParams;
import com.anthropic.models.messages.Message;

void main() {
    AnthropicClient client = AnthropicOkHttpClient.builder()
        .backend(BedrockBackend.fromEnv())
        .build();

    MessageCreateParams params = MessageCreateParams.builder()
        .model("global.anthropic.claude-opus-4-6-v1")
        .maxTokens(1024L)
        .addUserMessage("What is the capital of France?")
        .build();

    Message response = client.messages().create(params);
    response.content().stream()
        .flatMap(block -> block.text().stream())
        .forEach(textBlock -> IO.println(textBlock.text()));
}
```